**Shared project settings and ignored sandbox entries in Claude Code**

A team may share a project's `.claude/settings.json` that contains sandbox `allowRead` paths or `allowedDomains` entries. For teammates without a managed lock, those entries are worth keeping, even though they don't apply to someone whose managed settings set `allowManagedReadPathsOnly` or `allowManagedDomainsOnly`. That person sees Claude Code's warning that the allow entries are ignored under a managed lock and has two options: keep the shared entries and accept the warning, or delete the entries from the file the warning names, which clears it.